A parcel-tracking support agent was just pointed at Claude Opus 5, and its requests now fail with a 400 error. The developer rereads the system prompt, finds nothing that explains it, and wonders whether a prompt review can help at all.

The `/claude-api prompt-audit` command in Claude Code, part of the Claude API skill, examines request code as well as prose. In a support-desk example its top finding was in the code:

```text
1. budget_tokens returns a 400 on Opus 5 (support_agent.py:10).
```

The same run flagged contradictory rules, such as confirming before every refund while also processing every eligible refund immediately. It also flagged a `<scratchpad>` plus "reason step by step" scaffold, noting that this is now a request parameter rather than prose. The developer should run the command on the project and look for `budget_tokens` first.